**The Terraform module for Claude apps gateway on AWS**

`examples/gateway/aws/terraform`, in the anthropics/claude-code GitHub repository, is a Terraform module that deploys Claude apps gateway on Amazon ECS Fargate. It is the Terraform equivalent of `setup.sh`, the script in the same AWS example that runs the deployment walkthrough through the `aws` CLI. With the module, end-users provision and manage the gateway by running `terraform apply`. The module has the same status as the rest of the AWS example: it is a working example to adapt to one's own environment, not a supported production deployment.